**Cases, transcripts** is a field under **Data retention** that you see after selecting a workspace on the Claude Console's Workspaces page. For a Claude Platform on AWS workspace using Enterprise Frontier Safeguards (beta), it should show the bucket you selected under **Safety Case and Transcript storage**, the setting for where Anthropic sends Transcripts and Safety Cases for your team to read. If the field is missing or shows another bucket, contact your Anthropic account team before sending real traffic.